**Q: I'm new to all this, and I assumed the Clarity AI plugin for Claude was a finished, one-time snapshot of the SFDR 2.0 proposal that stays as it is. Is that right?**

That's mistaken. Clarity AI's listing says of the plugin: "This is a live tool that will evolve as we learn more from ongoing EU discussions and guidance." The plugin simulates how investment funds may be classified under SFDR 2.0, a framework proposed by the European Commission, and it draws on Clarity AI's proprietary modelling of the November 2025 proposal. The listing describes the EU discussions and guidance as ongoing, and Clarity AI says that the tool will change as the company learns more from them.